**Epiq Discover tools in Claude: what's step one?**

Resolve the project. The Epiq Discover listing in the Claude marketplace, which supplies tools for the Epiq Discover eDiscovery platform, gives a two-stage workflow: settle which project is in play, then act. Two tools handle the first stage:

```
list_projects
set_active_project
```

`list_projects` lists the projects, scoped to the authenticated user's permissions, and `set_active_project` sets the active one. Searches, document retrieval, reports, productions and other actions come after that. A project can be given by name, since the tools resolve names server-side and return the candidate list when a name is ambiguous.